Having HIPAA readiness enabled rules an organization out of one Claude API beta feature described here: organization webhook endpoints. Such an organization cannot use them, which includes the Delete Organization Webhook Endpoint method that removes an endpoint by its ID. Because the feature has beta status, callers elsewhere send the header `anthropic-beta: webhooks-2026-10-07` with each request, and they depend on Anthropic switching the feature on for their own organization.